**Q: I'm putting together the IP ranges for our Claude Enterprise allowlist. Headquarters is the obvious one. Is that enough, or what else should go on there?**

A: Headquarters alone is enough only if nobody connects from anywhere else. Your list of CIDR ranges (address blocks such as 2001:db8::/32) should cover your office locations, your VPN exit points, and any other approved access points. Completeness matters because requests from addresses missing from the allowlist are blocked, and omitting a required range could leave users locked out of Claude. For example, staff who connect through a VPN would be denied if its exit point weren't on the list. This applies to Claude Enterprise plans, the only plans with IP allowlisting.